**What runs after a Bash call, and what runs when a session begins, in the enterprise-devops sample plugin?**

`enterprise-devops` is the advanced Claude Code plugin example in the plugin-structure skill of Anthropic's plugin-dev plugin, and it has one command hook for each of those moments. After Bash tool use, a `PostToolUse` hook with matcher `"Bash"` runs `hooks/scripts/workflow/update-status.sh` with `"timeout": 15`. At the start of a session, a `SessionStart` hook with the catch-all matcher `".*"` runs `hooks/scripts/security/validate-permissions.sh` with `"timeout": 20`. The session-start part of `hooks/hooks.json` reads:

```json
"SessionStart": [
  {
    "matcher": ".*",
    "hooks": [
      {
        "type": "command",
        "command": "bash ${CLAUDE_PLUGIN_ROOT}/hooks/scripts/security/validate-permissions.sh",
        "timeout": 20
      }
    ]
  }
]
```